The session token in `CLAUDE_CODE_SESSION_ACCESS_TOKEN` works like any bearer credential. In a Claude Code self-hosted environment (cloud sessions on your own infrastructure, in public beta on Team and Enterprise plans), a script that Claude runs can send it in the `Authorization` header:

```bash
curl -H "Authorization: Bearer $CLAUDE_CODE_SESSION_ACCESS_TOKEN"
```

Your service then fetches the verification keys that Anthropic publishes, checks the token's signature, and reads its claims to decide what access the caller gets.